# Day one: the first long read and what it returned

Ines has built a job that re-reads Security posture activities from the Claude Compliance API Activity Feed once a day for her security information and event management (SIEM) system. The job normally looks back 15 days and records its start time when it completes. Today is its first run, so no start is recorded.

In that state, `created_at.gte` can go as far back as she needs, since the feed keeps activities for 6 years. She picks `2026-10-01T00:00:00Z`. The `data` array returns one activity, which she reads from top to bottom.

Its `id` is `activity_01Hq7ZtYc4Vb2NmKx8RsPd3W` and its `type` is `org_security_control_attestation_updated`. The organization appears twice, as the `organization_id` `org_01JuY4bkwkH1x4PodBJaWmh2` and as an `organization_uuid`. The remaining values are `"control": "directory_sync_enabled"`, `"action": "attested"` and `"status": "accepted_risk"`.

She writes the meaning in her notes. An attestation, a person's recorded statement about a control, was made for a control that had none. Its value is Accepted risk: the control is not in place, and the organization accepts the risk.

The `actor` object has the type `user_actor`. Its `email_address`, `priya@example.com`, and its `user_id` identify the person who attested, and an `ip_address` and a `user_agent` accompany them. The `created_at` value, `2026-10-20T15:04:00.220114Z`, is the time of the attestation.

The run completes and the job records its start. Before leaving, Ines adds the second special case to the code: if more than a day has passed since the latest recorded start, the next daily re-read sets `created_at.gte` to 15 days before that start.